A rooftop-solar design assistant reasons at length about panel layout, then inverter sizing, then wiring. Long sessions fill with that reasoning, and the developer is torn: the wiring step may lean on earlier thinking, but uploaded datasheets need room too.

Thinking block clearing gives control over that trade. The `clear_thinking_20251015` strategy of context editing, in beta on the Claude API under the header `context-management-2025-06-27`, manages `thinking` blocks from earlier assistant turns. Its `keep` parameter sets how much is preserved. Keeping more blocks maintains reasoning continuity, and clearing them more aggressively saves context space.

Prompt caching follows the same choice. Kept thinking blocks preserve the prompt cache and allow cache hits, while clearing invalidates the cache at the point where it occurs. The developer can keep more thinking while a design is evolving and clear harder when datasheets crowd the context.